# Listing Plugins in a Claude Enterprise organization

The Plugins API in the Claude API lets an organization read the Plugins created under it. Its listing endpoint is List Plugins, `GET /v1/organizations/plugins`, which returns Plugins with the newest first.

Plugins live in plugin marketplaces, and the listing covers two kinds. One is a marketplace that belongs to the organization. The other is a personal marketplace that belongs to an individual member. A Plugin from a member's personal marketplace is described as fully as one the organization owns. Its files are reachable too: the version archive endpoint downloads them, and such downloads can be recorded on the Compliance API activity feed.

Availability is narrow. Only Claude Enterprise organizations have the Plugins API. Claude Platform (Claude Console) organizations cannot use it, and neither can organizations with HIPAA readiness enabled.

Each entry in the result is a Plugin object. This excerpt of an example response shows its shape:

```json
{
  "id": "plugin_01JyHfbRkZvD1gW7oTqXc3Ne",
  "type": "plugin",
  "name": "code-review-helper",
  "display_name": "Code Review Helper",
  "owner": { "type": "organization" },
  "latest_version_id": "pluginver_01KaZmQpRsTuVwXyZ2b4c6d8",
  "served_version_id": "pluginver_01K9wPcHd4Rm2Tx8Vq6Ln3Sb",
  "served_version_pinned": true
}
```

The `type` is `"plugin"`, the `id` starts with `plugin_`, and both version IDs start with `pluginver_`. The full example object also carries `description`, `components` (a list that includes a `skill`), `content_scan`, `created_by`, `marketplace_id`, `reach`, `manifest_version` and `organization_installation_preference`.